**How do I remove one `metadata` key from a user profile? I left it out of my update and it's still there.**

Omitting a key preserves it. An update to a Claude Platform user profile (`POST /v1/user_profiles/{id}`) merges `metadata` key by key, following three rules. A key you send overwrites its stored value, a key sent with an empty string is deleted, and a key you leave out stays as it is.

So send the unwanted key with `""` as its value. With the Python SDK, where `profile_id` holds the profile's `uprof_` ID:

```python
client = anthropic.Anthropic()

profile = client.user_profiles.update(
    profile_id,
    metadata={"trial_cohort": ""},
)
```

This deletes `trial_cohort` and leaves the other metadata keys unchanged.